`startLiveTranscription()` is the call that enables live transcription in the Zoom Video SDK for Web. It belongs to the transcription client, obtained after joining a session. The Zoom plugin's live transcription guide, in Anthropic's knowledge-work-plugins repository, pairs it with a second step: setting the speaking language, which tells the system what language the user is speaking. The guide requires live transcription to be enabled on the Zoom account and available in the session.

```javascript
import { LiveTranscriptionLanguage } from '@zoom/videosdk';

const transcriptionClient = client.getLiveTranscriptionClient();
await transcriptionClient.startLiveTranscription();
await transcriptionClient.setSpeakingLanguage(
  LiveTranscriptionLanguage.English
);
```